Industry, headcount, revenue, and funding details can be looked up from Claude when a user has a company's website domain. The lookup, called company enrichment, handles either a single company or a batch of companies. It is a feature of the Apollo.io connector, which the Claude marketplace lists for the Apollo sales intelligence and sales engagement platform.